**I enabled both the bash tool and the code execution tool. Claude wrote a file with one and couldn't find it with the other. Bug?**

That is expected, because the two tools run in different places. With both in use, Claude has access to two separate execution environments. The bash tool's commands run in your local bash session, which your application owns. The code execution tool runs in Anthropic's sandboxed container. No state is shared between them, so a file created or a variable set in one doesn't show up in the other. When you offer both tools on the Claude API, prompt Claude to distinguish between the two environments.